A newly promoted office director at a regional logistics firm finds that her week is split among supplier contracts, undocumented procedures, a planned software switch, staffing questions and an upcoming audit. She wants to know whether Claude has a single add-on that covers this spread of work.

The Operations plugin, listed in the Claude plugin marketplace on claude.com, is aimed at this kind of job. Its listing describes its purpose as optimizing business operations, and it names five areas: vendor management, process documentation, change management, capacity planning, and compliance tracking. The description closes with the line "Keep your organization running efficiently."

Each of her five concerns matches one of those areas. To get the plugin, she opens its page at claude.com/marketplace/plugins/operations and selects "Add to Claude", which opens in a new tab.